Queue depth, pending items and workers are the figures a monitoring job can read for a self-hosted environment in Claude Managed Agents (beta). They describe the environment's work queue and come from a `GET` request to `/v1/environments/{environment_id}/work/stats`, authenticated with the `x-api-key` header. The API names this operation WorkQueueStats, and Python or TypeScript code calls it as `client.beta.environments.work.stats`.